**Getting Claude to revise a shared review**

Say a deal owner's comment on an NDA review shows that the review should be changed. You can have Claude make that edit in the doc, working from the same conversation where the question came up. Write a reply in the comment thread that states what to change, and make sure the Send to Claude option is checked. This is how a review in Claude Docs gets corrected after a teammate's question.